Context pollution is Anthropic's term, in "Building multi-agent systems: When and how to use them" (January 23, 2026), for what happens when an agent's context accumulates information from one subtask that is irrelevant to subsequent subtasks. It matters because large language models have finite context windows and response quality can degrade as context grows. Subagents, which are separate agents assigned a specific subtask, provide isolation: each one operates in its own clean context, focused on its particular task.